Sunita was saving edits to her Claude Code mod while one of its slow hooks was still working. Afterward, the agent the mod should add was missing, and she found this line:

```
first-mod: $.agent.register refused: the hooks module that made the call is no longer loaded (it was reloaded or removed)
```

The agent was not registered. The mod had been reloaded or unloaded before the `$.agent.register` call happened. Reloading brings in a fresh copy of the hooks module (the mod's hook code), and her call came from code still running in the old copy, namely the hook that hadn't returned. If that hook leaves the rejection uncaught, it fails and Claude Code skips it. Moving the call into `session.start`, which runs in each fresh copy, avoids the problem.